`event_deltas` in the Python SDK, or `event_deltas[]` as a query parameter, is set on a Claude Managed Agents (beta) stream connection and affects that connection alone. It does not switch live previews on for the session. The preview fragments (`event_delta` events with incremental assistant text) go only to the connection that opted in, and only for as long as it is open. The rule is the same for the session-level stream and for each thread stream.

```python
stream = client.beta.sessions.events.stream(
    session_id=session.id,
    event_deltas=["agent.message"],
)
```